**Choosing a workspace for a customer-managed encryption key**

A customer-managed encryption key (CMEK) on Claude Platform is attached to a workspace, and that workspace must be one that retains data. A new workspace is the ideal target. The reason is that attachment doesn't move existing data to the customer's key: whatever the workspace already holds stays under Anthropic's key. Have the workspace ready before starting the Admin API calls.